**Q: I like a tidy history, so before each Claude Fable 5.1 request I delete the old `clear_at` reminders. The API has cleared them anyway, so that's harmless, right?**

It does harm. Those entries are turn-scoped system messages (`role: "system"` with `clear_at: "next_user_message"`, in beta under the `mid-conversation-system-clear-at-2026-08-21` header). Deleting or rewriting one is an edit to earlier turns, even after the API has cleared it. The edit invalidates the thinking blocks that came after it, because the API's prefix check passes a thinking block only while everything before that block is unchanged.

The cleanup doesn't save tokens either: cleared copies are hidden from the model and cost no input tokens. Leave every earlier copy as it is and append a new one each turn.